**The Summary view mode**

Summary is a transcript view mode that Claude Desktop versions before 1.46388.1 list in the Code tab, in addition to Normal, Thinking, and Verbose. View modes set how much detail the chat transcript shows. If a session is still set to Summary when you update Claude Desktop, that session opens in Normal, the mode that collapses tool calls into summaries and shows full text responses.